# Worked example: moving a user's Claude Desktop on 3P data to a new laptop

A user of Claude Desktop on 3P (third-party deployments) is switching laptops. The relevant managed-configuration key is `claudeAiImport`, an object available since 1.10628.0 for importing Claude.ai chats and projects and earlier Claude sessions on the device. Its five attributes are `enabled`, `allowedOrganizationUuids`, `automatic3pImport`, `exportEnabled`, and `bannerBehavior`. This move uses three:

```json
{
  "claudeAiImport": {
    "enabled": true,
    "exportEnabled": true,
    "bannerBehavior": "show"
  }
}
```

**Old laptop.** `exportEnabled` defaults to false and does nothing unless `enabled` is on. With both set, the user saves their Claude data as a zip file. It can hold sessions, projects with their files, memory, scheduled tasks, saved skills, uploaded plugins, artifacts other than live artifacts, some app preferences, and local MCP server commands. Passwords or API keys inside them are included, so the file is sensitive data. The `/export` command is outside this setting.

**New laptop.** `show` puts the import prompt on a new chat or task always. The default, `detect`, prompts only when earlier Claude sessions are found, and the remaining value is `off`. In Settings → Import & export, which `enabled` (default false) also opens to Claude.ai data exports and earlier local sessions, the user confirms that the export is their own.

**Result.** Memory and some app preferences apply immediately. Non-live artifacts land where the user can list and open them, unless that type's setting is off. Tasks, plugins, and skills come in turned off, and local MCP servers start once the user adds them in a dialog. Each requires its setting to be on: `scheduledTasksEnabled`, `userPluginUploadsEnabled`, `skillCreationEnabled`, and `isLocalDevMcpEnabled`.